**A failing check that may appear as Passed**

The Security posture page may display Passed for a failing check. Suspect this when a stored `attested`, `changed`, or `renewed` activity with `completed` postdates your first run for the organization, and its first comparison finds `attestation` `null` and `status` `failed` with a `current_value`. Flag it for review immediately, as row 6 of the Compliance API's daily check directs. Other `completed` activities facing a `null` attestation leave nothing to compare, unless `status` is `not_attested` or is `failed` with `current_value` `null`. Those harmless cases are row 7, Expected.